The `x-amz-security-token` header carries the AWS session token in a curl call to Update Session, the beta Managed Agents operation, on Claude Platform on AWS. It accompanies the access key ID and secret access key used for SigV4 request signing:

```bash
--user "$AWS_ACCESS_KEY_ID:$AWS_SECRET_ACCESS_KEY" \
-H "x-amz-security-token: $AWS_SESSION_TOKEN"
```

Its value is an AWS credential. The Managed Agents session being updated is identified separately, by `$SESSION_ID` in the URL path.